**Is `scope` just `workspace_id` under a new name on API keys?**

Hoping a find-and-replace covers this for our Claude Admin API client on version `2026-10-21`.

**Answer:** It won't, because the values differ. In responses from listing, retrieving, and updating API keys, `2026-10-21` removes `workspace_id` and gives you `scope` to read instead. A key scoped to a workspace has that workspace's real ID in `scope.workspace_id`, and this includes keys in the default workspace. A key scoped to the organization has no `workspace_id` at all, and its `scope` is:

```json
{"type": "organization"}
```

A blanket replace would also break something that still works. The `workspace_id` filter on the API key list endpoint is unchanged, so keep using it when you filter keys.